**The `deadline` argument of `timed_stream()` and retries**

`deadline` is an optional `time.perf_counter()` reading passed to `timed_stream()`, the Python helper that times streamed Claude API requests in the Claude Cookbook's latency optimization notebook. With a deadline set, an `anthropic.APITimeoutError`, an `httpx2.TimeoutException` or a clock already past the deadline produces `TimeoutError` and no retry. An otherwise retryable error also becomes `TimeoutError` when the 10-second wait before the next try would not fit in the time remaining. These lines run in the handler for exception `e`:

```python
timed_out = isinstance(e, (anthropic.APITimeoutError, httpx2.TimeoutException))
if deadline is not None and (timed_out or time.perf_counter() >= deadline):
    raise TimeoutError from None
# ... checks for retryable errors ...
if deadline is not None and time.perf_counter() + 10 >= deadline:
    raise TimeoutError from None
time.sleep(10)
```